Drafts and rewrites that each sound like the person asking for them are the result promised, once that person's voice has been captured, by a connector in the Claude marketplace. The promise covers every draft and every rewrite the connector returns. It comes from the listing for Idiolect, a plugin meant to replace generic AI prose with the user's real writing voice.